**Sensitive data, checkable answers and delegated workflows**

Three practical problems come up when a scientist works with AI: how to get analysis help when the data is sensitive and should not be shared, how to receive an answer whose code, assumptions and sources are visible enough to verify, and how to delegate an entire workflow while testing whether its output is trustworthy. Learning to handle all three is the stated goal of the Claude Academy course AI Fluency for Scientists (beta).